Moving a conversation from one Claude model to another can cost it some earlier reasoning, and so can rewriting part of the history before resending it. In either case the Claude API may drop a thinking block, separately from any stripping of earlier-turn thinking that the model does by default. The rules that decide these cases go by the name preserved thinking.